A developer advocate preparing a live demo reuses the `agent_visualizer` helpers from the Claude Cookbook to display agent activity. They do not show her how the background orchestration job is progressing or when it ends.

The gap comes from message types. Dynamic workflows, the Claude Code feature that runs a Claude-written JavaScript script coordinating many subagents, emit `TaskProgressMessage` and `TaskNotificationMessage` events in the Python Agent SDK stream. The `agent_visualizer` helpers do not cover those events, so a workflow logger has to handle them itself. A small hand-written loop is enough:

```python
async for msg in query(prompt=prompt, options=options):
    if isinstance(msg, TaskProgressMessage):
        print(msg.usage.get("tool_uses", 0), "agent tool calls")
    elif isinstance(msg, TaskNotificationMessage):
        print(f"[{msg.status.capitalize()}] {msg.summary}")
```

The demo machine needs Claude Code v2.1.154 or later, a requirement met by the CLI bundled with `claude-agent-sdk` 0.2.90 and later.